**Home workspace and Claude Tag DMs on Slack Enterprise Grid**

A user's home workspace decides how one-to-one direct messages with Claude Tag are handled on Slack Enterprise Grid. Those DMs follow the home workspace, not the workspace that was paired (linked) with the Claude organization. A user homed in a Grid workspace that the pairing doesn't cover gets a redirect to setup instructions when they DM Claude, even after their account connects. Channels in the paired workspace keep working normally. Pairing the whole Grid rather than one workspace resolves it.